# Which scroll control do you need? A decision guide for Claude Code fullscreen rendering

Fullscreen rendering, a research preview in the Claude Code CLI, has several scroll controls with different jobs. Start from what you want to change.

**You know the multiplier you want.** Set the `CLAUDE_CODE_SCROLL_SPEED` environment variable, which multiplies the base scroll distance:

```bash
export CLAUDE_CODE_SCROLL_SPEED=3
```

The value `3` equals the default of `vim` and similar applications. Any positive number up to 20 is accepted. Fractions under 1, like `0.25`, slow down accelerated trackpad and wheel scrolling in terminals that amplify wheel events already. The JetBrains IDE terminal ignores the variable.

**You would rather find the speed by feel.** Run `/scroll-speed` and scroll while its dialog is open, because changes apply immediately. Adjust with `←` and `→`, press `r` for the auto-detected default, and save with `Enter`. The dialog moves in whole numbers as far as 10, and adds quarter steps down to 0.25 on terminals that support finer control. It is unavailable in the JetBrains IDE terminal.

**Slow notches feel right, but quick spins travel too far.** That is acceleration, which is independent of the base speed: spinning fast covers more distance than the same number of slow notches. Set `wheelScrollAccelerationEnabled` to `false` in `settings.json` for a constant rate per notch. This needs Claude Code v2.1.174 or later.

**Speed is fine, but the view starts tracking output again.** Auto-follow keeps the view on the newest output and pauses when you scroll up. To hold that pause even after you send a message or scroll to the bottom, open `/config` and set Auto-scroll to off.